**Adding scvi-tools through the organization's skills and plugins**

The organization's skills and plugins area in Claude.ai is where an Organization Owner on a Team or Enterprise plan adds the `scvi-tools` skill, also known as the scVI-Tools skill bundle. The owner opens it, selects the add button at the top, and uploads the skill ZIP file downloaded earlier. Beforehand, the skills and code execution switches in Organization settings should both be on.